**Do our people still have to pick chat or Cowork before they start a task?**

*Our onboarding guide for Claude Enterprise tells staff to decide up front whether to open chat or Claude Cowork. Is that advice still right?*

Not once they have unified Claude. Members of a Claude Enterprise organization used to choose between chat and Claude Cowork before they began working with Claude. Unified Claude brings the two together on web, desktop, and mobile, so that choice goes away. Both kinds of work can happen in the same conversation: the ordinary back-and-forth of chat, and agentic work, where Claude runs code or works with files and returns finished work to review. For members on unified Claude, the "pick one first" step can come out of your guide.